**No validation step, 50 PDF form fields, values from a spreadsheet. What can go wrong in an Agent Skill set up like that?**

Four kinds of error are possible when Claude applies the updates unchecked:

* It might refer to fields that the form doesn't have.
* It might produce values that conflict.
* It might miss fields that are required.
* It might apply updates incorrectly.

Claude can make mistakes on complex, open-ended tasks, and without validation nothing finds these problems before the changes are applied. The remedy is the "plan-validate-execute" pattern. Have Claude record the intended updates in an intermediate `changes.json` file, validate that file with a script, and apply the changes to the PDF after validation.